A startup founder builds on AWS but likes to try Anthropic's newest developer features as soon as they appear. She worries that going through a cloud provider means waiting for them.

Claude Platform on AWS is the option that speaks to this. It gives developers access to the full Claude Platform, and Anthropic operates it. According to Anthropic, new features and betas typically arrive the same day as on the native Claude Platform. "Typically" is Anthropic's word, so she should read same-day arrival as the usual pattern and not as a guarantee for each release. The operator is what separates it from Claude on Amazon Bedrock, where developers build with Claude models through AWS's own service. Anthropic says customers can combine such options as their needs change.